# Design note: running several Claude Code tasks at once

**Goal.** Our team wants to run multiple Claude Code tasks at the same time without working in an IDE or terminal. Two surfaces are candidates: the Claude desktop app and Claude Code on the web.

**Option 1: the Claude desktop app.** This standalone app includes Claude Code. It runs multiple sessions side by side, presents diffs for visual review, schedules recurring tasks, and starts cloud sessions. A developer installs it, opens Claude, signs in, and clicks the **Code** tab. Downloads exist for macOS (Intel and Apple Silicon), Windows x64, and Windows ARM64. Our Ubuntu and Debian users can install it with apt, with the caveat that the app is in beta on those systems.

**Option 2: Claude Code on the web.** This surface runs in the browser at claude.ai/code and requires no local setup. It runs multiple tasks in parallel, works on repositories that a developer doesn't have locally, and suits long-running tasks that someone kicks off and checks once they are done. It is available on desktop browsers and in the Claude app for iOS and Android. When the work is longer, a developer can create a project and let Claude coordinate the parallel sessions.

**Decision.** Visual diff review and recurring scheduled tasks go to the desktop app. Long-running tasks and repositories we haven't got locally go to the web. A longer body of work goes into a project in Claude Code on the web, where Claude coordinates the sessions.